**One set of brand values in two files**

Exact brand values appear twice in a design system, the folder that Claude Desktop on third-party (3P) 5.11492.0 or later uses to give Claude a brand. The stylesheet form has `:root` variables, classes for text styles, and `@font-face` rules that load fonts in designs:

```css
:root {
  --brand: #0b5fff;
}
.heading {
  font-family: var(--font-sans);
  font-size: 32px;
  line-height: 40px;
  font-weight: 700;
}
```

This stylesheet is `tokens.css`. The other form lists colors, text styles, spacing, and corner radius with names and usage notes, and it is `tokens.json`. The two should match, so a change to the JSON file is repeated in the CSS file.